Create endpoints in Claude Managed Agents (beta) are the operations that make new resources, for example an agent, a session or an environment. Each organization may send these endpoints up to 300 requests per minute. The allowance is lower than the one for read endpoints such as retrieve and list, which Managed Agents limits separately at 1,200 requests per minute.